**Keeping login and tool calls on the same tenant**

Oleg's company serves staging and production from one hostname and picks the tenant from a request header. He needs sign-in traffic to land on staging along with his tool calls, and he had considered a local proxy to inject the header.

The MCP Inspector handles this through the server's custom `headers`. A header such as `X-Environment: staging` is also sent on the OAuth requests made to that server's own origin: protected-resource and authorization-server discovery, client registration, the code exchange, refresh, and revocation. The MCP endpoint and the OAuth endpoints beside it then stay consistent.

These headers never go to any other origin. An authorization server elsewhere was named by the server under test, not by Oleg, and custom headers often carry credentials. `Authorization`, `Cookie`, and framing and content-negotiation headers are never copied.